**`tool_choice` of type `any`**

`any` is one of three `tool_choice` types in the Claude API, next to `auto` and `tool`. It tells Claude that it must call one of the provided tools while leaving the selection to Claude. In the Anthropic Python SDK:

```python
tool_choice={"type": "any"}
```

Like `tool`, it is a forced mode. Claude Haiku 5.5 accepts it, and Claude Opus 5.5, Claude Sonnet 5.5 and Claude Fable 5.1 reject it with a 400. On those three models, the alternatives are `auto` with an explicit instruction naming the tool, `"strict": true` in the tool definition, or structured outputs (`output_config.format`).